# Telnyx AI plugin: the assistant and knowledge base skills

Telnyx AI is a plugin listed in the Claude marketplace on claude.com. According to its listing, it helps troubleshoot Telnyx messaging, numbers, voice events and AI Assistants with ten offline guides, and it compares sample configurations and interprets delivery, routing and indexing results. Three of its skills deal with assistants, their conversations and knowledge bases.

The first, `assistant-diff`, works on configuration. It takes two synthetic (sample, not real) snapshots of a Telnyx AI assistant's configuration and compares them for changes to the model, the tags and the webhook timeout. Its intended use is configuration review. It is not for judging how conversations performed.

The second, `conversation-quality`, reads synthetic Telnyx conversation quality records. From them it counts the reported errors, and it compares the measured p95 response latencies against a chosen threshold. The term p95 means the 95th percentile, the latency at or below which 95 percent of responses fall.

The third, `embedding-status`, concerns a Telnyx knowledge base embedding task that already exists. It explains the status of that task, including the case of partial success, and recommends the next diagnostic check. It does so without starting another task.

Each skill therefore has its own input: a pair of configuration snapshots for `assistant-diff`, quality records for `conversation-quality`, and the status of an existing task for `embedding-status`. The first two are described as working with synthetic data.